**The split by project: fixed parts and movable parts**

The split by project in Claude Platform's Usage and Cost Analytics API (beta, header `analytics-usage-cost-2026-08-24`) leaves usage in the project that it was assigned to when it occurred. Unassigned usage, meaning usage that had no project at that time, can move if it's from before December 15, 2026 (UTC). A past month's split can be calculated again, and that usage can then enter a project for the first time, go to another project, or end up in the rows with no project.